Gainsight (CS) makes a claim about scope in its Claude marketplace listing. With unified, real-time context from Gainsight CS, the listing says, a user's AI workflows can identify actions and execute them across the user's entire customer book of business. In the listing's description, the workflows both find the actions and carry them out.